Configuring workload identity federation (WIF), managing customer-managed encryption keys (CMEK), or pulling a rate limit report are administrative jobs, not conversations with a model. On Claude Platform they share one interface with member, role, invite, workspace, workspace member, API key and service account management, and with usage and cost reports. That interface is the Admin API, reached at `https://api.anthropic.com/v1/organizations/*`. It looks after the Anthropic organization itself, so a request meant to generate text with Claude does not go there.